On a small game studio's tools team, Rina knows that nobody remembers to ask for tests at the end of a long day. She is planning a test-writing agent and wants it to step in once code has been written. The AI-Assisted Agent Generation Template in the plugin-dev plugin for Claude Code (anthropics/claude-plugins-official) advises putting this preference into the request itself. Under "Include Triggering Preferences" it says to tell Claude when the agent should activate, and it gives this example:

```
"Create an agent that generates tests. It should be triggered proactively after code is written, not just when explicitly requested."
```

The second sentence carries the preference: proactive activation after code is written, in addition to explicit requests. Rina adds a sentence of that kind to her own description before sending it to Claude for generation.